A hotel chain's concierge agent should remember guest preferences from one stay to the next. Its sandbox runs on the chain's servers using the `ant` command-line worker, and the folder of remembered preferences never appears.

Memory stores, which Anthropic hosts and which are attached to a session as `memory_store` resources, do work on self-hosted Claude Managed Agents environments, but only through certain workers. The `EnvironmentWorker` in the Python, TypeScript or Go SDK downloads each store to `/mnt/memory/<store-name>/` and syncs it periodically. The `ant` CLI worker does not mount them. Porting the worker to C#, Java, PHP, Ruby or Rust would not help either, since self-hosted memory stores are unavailable in those SDKs.

The team should replace the CLI worker with an `EnvironmentWorker` in Python, TypeScript or Go. On Claude Platform on AWS and Claude Models on Google Cloud (Anthropic managed), self-hosted sessions cannot use memory stores at all.